# Before escalating a Compliance API 503: a checklist

Some 503 responses from the Compliance API end in a message to your Anthropic representative. The conditions for escalating differ between local session reads and deletes.

**In every case**

- [ ] Save the `request-id` response header from the failed request and include it in the report.
- [ ] Check status.anthropic.com for a service-wide incident.

**Local session endpoints** (sessions that run on users' machines)

- [ ] Confirm that the condition has recurred across runs. This threshold applies to all four bodies: index unavailable, captured content unavailable, retention overrides not evaluated, and session tags unreadable.
- [ ] If the message is "Captured content is temporarily unavailable. Try again shortly." on the messages endpoint and the organization uses a customer-managed encryption key, inspect the key in your key management service first. Escalate only if the error continues while the key is usable.

**Deletes in the new projects experience**

These items apply to `DELETE /v1/compliance/apps/projects/{project_id}` and to `DELETE /v1/compliance/apps/chats/files/{claude_file_id}` on one of the project's files.

- [ ] Read `error.details.error_code` and confirm that it is `deletion_not_run` or `organization_data_location_unknown`.
- [ ] Follow `x-should-retry`. Retry with exponential backoff on `true`, and send no retry on `false`, which is the only value that accompanies `organization_data_location_unknown`.
- [ ] Find out whether an earlier call has already deleted the project.
- [ ] Escalate if the content remains and you still need it deleted.